**Q: I figured declaring an `outputSchema` on every tool was just good documentation, even on the ones that usually reply in Markdown. No harm in that, surely?**

There is harm, because v2 of the MCP TypeScript SDK (`@modelcontextprotocol/server`) enforces the schema. Once a tool declares an `outputSchema`, every successful result must include `structuredContent` that matches it. If a result doesn't, the SDK replaces it with an output validation error.

That collides with Markdown mode, where the mcp-builder skill's SDK v2 guide (anthropics/skills repository) has a tool return only Markdown text. Such a result has no `structuredContent`, so it would fail the check. The guide's advice is to declare `outputSchema` only on tools whose output is always JSON.